**Q: I deleted a memory, so its history is gone too, right?**

Not so. Calling the Claude API's beta Delete a Memory endpoint removes the memory but leaves its versions in place. The List Memory Versions endpoint continues to return those versions for as long as they are retained.

Retention is counted per version. Each one is kept for at least the version retention period, measured from when that version was written. The exception is deletion of the memory store itself, in which case that minimum no longer applies. Seeing versions of a memory after you received a `memory_deleted` confirmation is therefore expected behavior.